# Post-incident review: an agent kept missing its Jira tools (Claude tool search, regex variant)

**System.** An engineering assistant on the Claude Messages API has 140 tools for Slack, GitHub and Jira. It uses `tool_search_tool_regex`, and most definitions are deferred (`defer_loading: true`), so they load only when a search finds them.

**Symptom.** Users asked to "file a bug", and the ticket-creation tool was absent from the `tool_references` that searches returned.

**Findings.**

- The tool was named `mk_item` and described as "Creates item." Neither field contained "bug", "ticket" or "issue".
- Jira tools shared no prefix, so no single pattern matched the group.
- A pattern such as `create` matched dozens of tools. A search returns up to 5 matches by default. Claude can set `limit` to an integer between 1 and 10,000 in its search input, but a larger result set does not repair a description that never matches.
- Long alternation patterns are a bounded workaround, since regex patterns stop at 200 characters (BM25 queries stop at 500).

**Changes.** The team prefixed names by service (`jira_`, `github_`, `slack_`) and rewrote descriptions in the words users type:

```json
{
  "name": "jira_create_issue",
  "description": "File a bug, ticket or issue in Jira",
  "input_schema": {
    "type": "object"
  },
  "defer_loading": true
}
```

The system prompt gained a section on tool categories: "You can search for tools to interact with Slack, GitHub, and Jira."

**Follow-up.** The team now records which tools Claude discovers and revises the descriptions of tools that fail to surface when they should.